**Questions about answering and editing in Claude Code's screen reader mode**

**How do I pick an option in a menu?**
With screen reader mode on, menus that otherwise use the arrow keys turn into numbered lists, and permission prompts are among them. Claude Code reads out one numbered line per option and then a `Select with numbers` prompt that gives the valid range. Type the number and press Enter.

**What if the number isn't on the list?**
Claude Code announces the range that is valid, and you can try again.

**Can I back out of a menu?**
Escape cancels it when its prompt ends with `or Escape to cancel`.

**Does the `/effort` selector still use a slider?**
Only outside screen reader mode. Inside it, `/effort` is presented as a numbered list like the other menus.

**Are yes-or-no prompts numbered too?**
They take a typed answer in place of a two-option menu. Enter `y`, `n`, `yes` or `no`, then press Enter.

**Will I hear what a delete shortcut removed?**
Claude Code announces the deleted text for word and line deletions. `Ctrl+K` deletes to the end of the line, while `Ctrl+U` or `Cmd+Backspace` deletes to its start. Words go with `Ctrl+W` or `Alt+D`, with `Ctrl+Backspace` on Windows, or with `Option+Delete` on macOS.

**A colleague doesn't use screen reader mode. Can they be alerted when Claude is waiting?**
Yes. Giving the `preferredNotifChannel` setting the value `"terminal_bell"` makes Claude Code ring a terminal bell outside screen reader mode when Claude is waiting on them.